Twenty-four tool names appear on the Claude marketplace page for one TikTok advertising plugin. The list opens with `advertiser_info_get` and also contains `auth_advertiser_get`, `bc_get` and `page_get`, plus two names that start with `identity`: `identity_get` and `identity_video_get`. All 24 belong to TikTok for Business, the plugin for creating, managing and analyzing advertising campaigns on TikTok from Claude.